Spotting an attack as it forms, tracing the infrastructure behind it across channels, and dismantling that infrastructure at the source are tasks that Doppel groups under a single offering, according to its Claude Marketplace listing. Doppel is a social engineering defense platform powered by Claude. The offering that handles this infrastructure-focused work is called Digital Risk Protection.